**Reference card: batch class names by client path (Claude Java SDK)**

Claude's Message Batches API (`POST /v1/messages/batches`) takes many Messages API requests at once, runs them asynchronously and charges 50% of standard prices. In Java, every batch call starts from one of two entry points, and the entry point decides which classes the code names.

| Role | Ordinary batch | Batch that needs a beta feature |
|---|---|---|
| Entry point | `client.messages().batches()` | `client.beta().messages().batches()` |
| Describes the batch to create | `BatchCreateParams` | `BatchCreateParams` |
| Params for results | `BatchResultsParams` | `BatchResultsParams` |
| The batch object | `MessageBatch` | `BetaMessageBatch` |
| The result of one request | `MessageBatchIndividualResponse` | `BetaMessageBatchIndividualResponse` |

The two params rows show the same name in both columns. These are the classes that carry input to a call, and only the package tells the versions apart. The last two rows are result classes, which carry what the API returns, and their beta versions put `Beta` in front of the ordinary name.

Since the params names are identical, the import line is the place where the choice is made:

```java
// pairs with client.messages().batches()
import com.anthropic.models.messages.batches.BatchCreateParams;

// pairs with client.beta().messages().batches()
import com.anthropic.models.beta.messages.batches.BatchCreateParams;
```

Take the line that matches the entry point in use. `BatchResultsParams` needs the same care: code on the beta entry point gets it from `com.anthropic.models.beta.messages.batches`. A variable declared as `BetaMessageBatch` announces its path in its type name, whereas a `BatchCreateParams.builder()` call reads the same on either path until the import is checked.